**Removing a workspace override**

*To put a Claude workspace back on the organization's limit, do I send 0?*

Send `null`. When you set workspace limits through the Rate Limits API (Admin API), an integer `value` of zero or greater stores an override for that limiter type, so `0` counts as an override. A `null` value clears the override, and the workspace goes back to inheriting the organization's value.

This body for `POST /v1/organizations/workspaces/{workspace_id}/rate_limits/{rate_limit_id}` clears the override on input tokens per minute:

```json
{
  "limits": [
    { "type": "input_tokens_per_minute", "value": null }
  ]
}
```

If that limiter type had no override to begin with, clearing it changes nothing. In the Python SDK, write the null as `None`.